`handle_callback` is a Python handler for the Linked billing (Claude Platform OAuth, beta) redirect. It raises `ValueError` for a `state` or `iss` mismatch, `PermissionError` for an `error` parameter, and `RuntimeError` for an unsuccessful code exchange. On success it returns the JSON with `connection_id` and the tokens.

```python
import os
import secrets
from pathlib import Path

import httpx2  # comes with the Anthropic SDK


def handle_callback(params: dict[str, str], state: str, code_verifier: str) -> dict:
    if not secrets.compare_digest(params.get("state", "").encode(), state.encode()):
        raise ValueError("state does not match")
    if params.get("iss") != "https://identity.anthropic.com/users":
        raise ValueError("iss does not match")
    if "error" in params:
        raise PermissionError(params["error"])

    assertion_file = Path(os.environ["CLIENT_ASSERTION_FILE"])

    response = httpx2.post(
        "https://auth.claude.com/v1/oauth/token",
        json={
            "grant_type": "authorization_code",
            "code": params["code"],
            "code_verifier": code_verifier,
            "redirect_uri": "https://app.example.com/claude/billing/callback",
            "client_id": "clid_01ABcDeFgHiJkLmNoPqRsTuV",
            "client_assertion_type": "urn:ietf:params:oauth:client-assertion-type:jwt-bearer",
            "client_assertion": assertion_file.read_text().strip(),
        },
        timeout=10,
    )
    if not response.is_success:
        raise RuntimeError(f"Exchange failed: {response.status_code} {response.text}")
    return response.json()  # connection_id and the tokens
```